**Our Claude agent reads web pages and screenshots. Any cheap way to lower the input tokens from those?**

Each input type has its own lever. For pages, the web fetch tool's dynamic filtering keeps boilerplate out of the fetched content. For screenshots and other vision inputs, image resizing brings the image down to an appropriate size. Both leave fewer input tokens to pay for.

Anthropic has a measurement involving image resizing. On an earlier Claude model, an issue-triage agent processed 20 real bug reports with screenshots, and then a longer variant with 2.6 times the tokens. With prompt caching already on, input trimming made both runs cheaper still. That trimming combined image resizing with tool search, which loads tool definitions only when needed.